**I assumed the Motherboard connector only gives Claude the text of our manuals, with no view of the pages themselves. Is that right?**

That assumption is mistaken. With the Motherboard connector, Claude can read the exact pages of service manuals and source documents, and this includes their page images. It can also read your company's SOPs, the standard operating procedures kept in your Motherboard workspace. Beyond opening a single document, Claude can search service knowledge across all of these materials, so you do not have to know in advance which manual or procedure holds the answer. All of this is read-only access, and Claude sees only the documents that your own Motherboard account is allowed to see.